A street-art mapping site keeps each mural picture online and needs a written description under every one. The developer's first draft downloads the picture, converts it to text and forwards it, which is more work than the job requires.

Claude API vision accepts a web address directly through an image block whose `source` has `type: "url"`. The complete TypeScript SDK request puts that block and a text instruction in one user message:

```typescript
import Anthropic from "@anthropic-ai/sdk";

const client = new Anthropic();

const response = await client.messages.create({
  model: "claude-opus-5-6",
  max_tokens: 16000,
  messages: [
    {
      role: "user",
      content: [
        {
          type: "image",
          source: { type: "url", url: "https://example.com/image.png" },
        },
        { type: "text", text: "Describe this image" },
      ],
    },
  ],
});

for (const block of response.content) {
  if (block.type === "text") console.log(block.text);
}
```

The developer swaps in each mural's address. The loop checks `block.type` first because `response.content` is a discriminated union, and TypeScript reports an error on `.text` without that narrowing.